**`Skipped sources` and `Partly applied sources`**

`Skipped sources` and `Partly applied sources` are two lines in Claude Code's `/status` output. Each names a managed settings source that reached the machine but that Claude Code didn't select.

* `Skipped sources` means Claude Code selected another source. It requires v2.1.242 or later.
* `Partly applied sources` means the developer is signed in to an Enterprise Admin Console organization, and some of the named source's settings apply alongside the organization's. It requires v2.1.336 or later.